**Q: Our customer came back asking for a lower price. If I'm using Claude for Manufacturing, does it just spin up a fresh quote for them?**

No. The quote-build skill in Anthropic's Claude for Manufacturing plugin covers this in Step 9, the negotiation loop, and it tells Claude to revise the existing quote in place. Alongside the revision, Claude is to preserve a change record showing what moved and why it moved. The skill's position is that "A counter is not a new quote." Its reasoning is practical: a plant that issues a new quote for each counter ends up with four versions in circulation and no record of what was conceded along the way.